**Bright Data plugin: structured data from major websites**

The Bright Data plugin for Claude Code extracts structured data from 40+ major websites. Its Claude marketplace listing names seven of them: Amazon, LinkedIn, Instagram, TikTok, YouTube, Facebook and Reddit, followed by "and more". This extraction is listed as a separate ability from the plugin's scraping of webpages as markdown and from its Google search with JSON results.